**Eight weeks from when?**

A bid that says only "8 weeks" names no starting point and does not separate the first article from production. A buyer should instead ask for two lead times, one for each stage, measured from an identified event; receipt of order and receipt of tooling approval are examples. Claude for Manufacturing's supplier-quote-request skill makes this part of the mandated bid structure in its reference file `bid-comparability.md`.